An operations analyst is building a published report page with Claude Code. He wants the page to pull information from the services he has connected and to let readers save a file. So far he has been guessing at what such a page is allowed to do once it is live.

The page is an artifact, and Claude Code includes a bundled skill, a prompt handed to Claude, that answers the question:

```
/artifact-capabilities
```

This skill loads the reference for the runtime capabilities a published artifact can use, such as calling the user's connectors or offering a file download. The reference includes which of those capabilities his account has, so he can plan the report around what is actually available to him.

`/artifact-capabilities` is offered only in some sessions that have artifacts. Typing `/` followed by a few letters filters the command menu and shows whether his session lists it.